Farid's lesson-planning app saves a teacher's edited note, then displays the text from the response as confirmation. The screen comes up blank even though the request returned status 200, and he fears that the note was wiped.

The blank field is expected with the beta Update a Memory endpoint on Amazon Bedrock. The endpoint returns a `BetaManagedAgentsMemory` object, which represents a text document at a path inside a memory store. Its `content` is `null` whenever the response uses `view=basic`, and `basic` is the default for updates. A `null` there reflects the view, not the stored text. Farid can add the `view` query parameter so that the response includes the text:

```
POST /anthropic/v1/memory_stores/{memory_store_id}/memories/{memory_id}?view=full
```

Without it, he still receives `content_size_bytes` and `content_sha256`, which are always set.